An operations engineer at a freight company has an agent that never kicks off the planned runs he expected from it. He has been rewording its prompt for an hour and now wonders whether it is permitted to start them.

The setting to check is `workflows` in Claude Managed Agents (beta API). The session object that Create Session (`POST /v1/sessions`) returns has this field inside `agent.multiagent` when the configuration's type is `multiagent_20261001`. It states whether the agent can start workflow runs.

- `type: "disabled"`: the agent cannot start workflow runs.
- `type: "enabled"`: it can. Here `inline_agents` says whether a run's plan can define unsaved agents of its own, and `predefined_agents` gives the full definitions of the saved agents that the plan can use.

Spawning session threads is governed by a separate field, `subagents`, so he should read `workflows` specifically.